Whichever React Native version an app uses is the reference point for two checks when setting up Zoom's Meeting SDK wrapper on iOS. One check covers the iOS deployment target, and the other covers the settings in the Podfile. Developers are advised to confirm both against their React Native version. This recommendation appears in the iOS Setup Notes for the Zoom Meeting SDK React Native wrapper, a reference file inside the Zoom plugin for Claude, which is partner-built and lives in the GitHub repository anthropics/knowledge-work-plugins.